**Q: I thought a Claude data export would hold my wellbeing setup, like quiet hours and break reminders. Isn't that in there?**

Those settings aren't exported. Claude data exports leave out your break reminder and quiet hours settings, so the export won't give you a copy of them. To see what you've set, open **Settings > Wellbeing** in Claude, or **Settings > Time and focus** in the older Settings layout. The mix-up is understandable, because on the web and Claude Desktop the monthly recap also sits under Wellbeing in the updated layout, in the Reflect area. Saved monthly recaps are included in the export, while the break reminder and quiet hours settings next to them are not.